**Handed the research step to a subagent, and the final answers got worse. Why?**

A likely cause is that your deciding model needed the material it no longer sees. In Claude API cost work, a subagent is the lever for a single self-contained step that produces bulky intermediate output, and it can optionally run on a cheaper Claude model. The saving comes from keeping those intermediates away from the main model's context.

The same separation is the weakness. When the model that makes the final decision has to see the intermediate context to judge well, delegation is a poor fit. Ask whether the step is really self-contained. If your eval shows lower cost but lost accuracy, revert the change and record the reason, since a cheaper run that fails is not an optimization.